**Design note: deciding what a compaction summary must keep**

**Background.** Our long-running agent on the Claude API will use compaction. When a conversation nears the context window limit, compaction summarizes its contents and reinitiates with the summary. The distillation is high-fidelity, so the agent proceeds with minimal performance degradation, but the earlier messages are replaced.

**Where the design choice sits.** The mechanism is short: turn the conversation into text, have the model summarize it, and put the summary in place of the old messages. The Claude Cookbook (March 20, 2026) illustrates it with a Python function of about 25 lines, `demo_compact(client, messages: list[dict], model: str) -> list[dict]`, whose result is a new message list containing the summary alone. That function is a teaching sample beside the robust first-party API version. Its instruction to the summarizer reads:

```text
Summarize the following agent transcript, preserving key decisions, facts learned, and open threads. Be concise.
```

What a summary retains depends on a compaction prompt like this one, which makes the prompt our main control.

**Expected outcomes.**

- Kept: the agent's goals, key decisions, facts and major discoveries.
- Not preserved: the specific order of actions and the exact wording of earlier turns.
- At risk: specific numbers, which the summary may drop.

**Risk.** We are trading what must be retained against what can safely go. Compacting too aggressively can remove subtle but critical context, and the loss may stay hidden until a later step reveals why the detail mattered.

**Decision.** Before writing the prompt, we will list the figures and phrasings that later steps rely on, such as the lifespan numbers in a research comparison, and name them in the prompt as items to retain. No later step should depend on reconstructing the original action sequence from the summary.